**From Idea to Finished Work: The Stages of a Claude Cowork Project**

Claude Cowork is Anthropic's agentic AI system for knowledge work, built to produce finished work from an objective. This sequence draws on Anthropic's July 16, 2026 guidance for using it with Claude Fable 5.

**Stage 1: An unformed idea.** People starting a task do not always know what they are trying to accomplish. Anthropic recounts how one of its data scientists arrived with an idea for an analytics dashboard before the team had worked out what it should show.

**Stage 2: Evolving the idea.** Anthropic suggests two prompts for this. To get options, a user can write: "Here is roughly what I want. Give me three ways you could take it, with a quick sample of each." To be interviewed by Claude, a user can write: "Before you start, ask me everything you need to know to get this right." In the dashboard story, Claude Fable 5 read the team's usage data and ranked the metrics that would have caught sooner the problems that take weeks to get noticed. The conversation produced a clickable prototype and a shortlist of metrics worth adding.

**Stage 3: Planning.** On a large task, Claude sets a plan at the start.

**Stage 4: Parallel execution.** A big job is broken into parts that run at the same time. Each part has its own subagent, a separate instance of Claude that completes one part of the job and reports back.

**Throughout: Checking.** Claude can compare its own results against the opening plan as the work proceeds.